Adding another account from a bank already connected to Claude's Personal Finance means linking that bank again and, on the account selection step in Plaid (the network Claude uses to reach banks), sharing the added account plus all the others Claude should read. This holds for the beta on Pro, Max and Ultra plans in the US. When a linking attempt turns up no account that Claude didn't already have, Personal Finance reports it as "[Bank] is already linked." or "Nothing new was linked."